A tabletop role-playing companion runs sessions that last for hours, and the transcript keeps growing. Its developer uses Claude Fable 5.2 on Amazon Bedrock and hopes to drop a hand-written routine that condenses old turns, letting the platform shrink the history.

Claude Platform's feature for condensing a long conversation is compaction, which is in beta on Bedrock generally. For this model, several variants should not be counted on. Anthropic's docs list neither Claude Fable 5.2 nor Claude Mythos 5.2 on Bedrock for on-demand compaction, background compaction, keep-tail compaction, or the tool runner compaction helper.

Bedrock serves both models only on `bedrock-runtime`, so Bedrock's general beta status does not settle the matter. The developer should not build the design around any of those four on Bedrock; the existing condensing routine remains a workable alternative approach.